**Stating what a successful student can do**

What can a student do once they have the understanding being checked, and how does that appear in these particular items? Anthropic's `k12-check-for-understanding` skill asks Claude to answer both parts in two sentences, keeping the description of the student's ability scoped to the confirmed focus. The answer fills the `Learning goal` row in the math check's meta block, the six labeled rows that describe the check. This instruction is part of `references/math.md` in the `k12-teacher-skills` repository on GitHub.